**What extra reach does the Admin role have in the Claude Console on Claude Platform on AWS?**

The Claude Console has two roles, Admin and Developer. On Console pages that bypass IAM action checks, either one can see the whole organization's usage, cost, and rate limits. Admin adds more on top of that.

An Admin can view request metadata on the **Logs** page. An Admin session can also change settings that sit outside IAM, such as spend limits for the organization and for each workspace.

Take this into account when granting `AssumeConsole`, the IAM action that allows Claude Console sign-in from the AWS Console. Give it only to principals who may see and act on the whole organization.